`using Anthropic;` brings `AnthropicClient`, the client for calling the Claude API, into scope in a C# file. The directive depends on the official Anthropic C# SDK being part of the project, which one shell command arranges:

```bash
dotnet add package Anthropic
```

After that, two lines yield a client object:

```csharp
using Anthropic;

AnthropicClient client = new();
```

The empty `new()` takes no options and resolves credentials from the environment.